Users setting up the Claude for Manufacturing plugin should not have to type out information they have just supplied in a document. To prevent that, Claude is told to state the value it found, say which file it came from, and ask the person to accept or fix it. The `onboarding` skill calls this form of question "confirm or correct", and it applies to anything a Step 2 document already answered.